Update Session is a beta endpoint in the Managed Agents part of the Claude API. It is called with the HTTP method POST at the path `/v1/sessions/{session_id}`, and it modifies a session that already exists. The path carries a single parameter, `session_id`, a string that names the session to be changed. The changes themselves go in the JSON request body.

```
POST /v1/sessions/{session_id}
```